SDK version determines how a worker built with the official SDK handles tool calls on a self-hosted Claude Managed Agents server. With the latest version, the worker holds a call that needs approval until the approval comes, and it never runs a call that a policy denies. With an earlier version, the worker runs every tool call as soon as it arrives, whether or not it was approved or denied. Build the worker on the latest SDK version.